**Q: When a state has no weather alerts, `get_alerts` in the TypeScript MCP weather server throws, right? I was planning to treat that case as a failure.**

It doesn't throw in that case. In the Model Context Protocol (MCP) weather server tutorial (TypeScript MCP SDK 2.0.0 or higher), having no active alerts is an empty list, not an error. The handler uppercases the state code, requests the active alerts for that area, and throws an `Error` when the request returns no data. Below, `makeNWSRequest` is the tutorial's helper that fetches JSON from the National Weather Service API and returns `null` on failure, and `AlertsResponse` is the type of the reply.

```typescript
const NWS_API_BASE = "https://api.weather.gov";

// Inside the handler, async ({ state }) => { ... }
const stateCode = state.toUpperCase();
const alertsUrl = `${NWS_API_BASE}/alerts/active/area/${stateCode}`;
const alertsData = await makeNWSRequest<AlertsResponse>(alertsUrl);

if (!alertsData) {
  throw new Error(`Unable to fetch alerts for ${stateCode}.`);
}
```